**Q: If I edit only the beta header values on my Anthropic vault in Terraform, it updates in place, correct? And what happens when one of those values goes stale?**

Correct. When the `betas` list is the only thing that changes on an `anthropic_beta_vault` resource, the Anthropic Terraform provider updates the resource in place. That list holds extra values for the `anthropic-beta` header, sent alongside `managed-agents-2026-04-01` and the provider's own `betas`. If the API stops accepting one of the values, correct the list in your configuration and then apply with refresh turned off:

```shell
terraform apply -refresh=false
```

The in-place behavior is stated for changes to that list alone.